**Q: My setup is a bit different: I keep a personal access token in `GH_TOKEN` for the GitHub CLI. Claude Code's `/install-github-app` says single sign-on authorization is needed. Where do I authorize that kind of token?**

You do it in your GitHub token settings:

1. Open github.com/settings/tokens.
2. Select **Configure SSO** on the token that `GH_TOKEN` holds.
3. Authorize the organization that owns the repository.
4. Run `/install-github-app` in Claude Code again.

Claude Code shows `Single sign-on authorization needed` when the repository's organization enforces SAML single sign-on and the token the GitHub CLI uses isn't authorized for that organization. The other fix, `gh auth refresh -h github.com -s repo,workflow`, is the route for people who authenticate with a GitHub CLI login.